**A Claude Desktop lockout that Claude Console organizations can cause**

An administrator of a Claude Console organization might try to tie Claude Desktop to that organization by putting its ID, with nothing else, into the app's device policy. The result would be that the organization's own people are shut out of Claude Desktop. The key involved is meant for a claude.ai organization ID, the one shown in claude.ai admin settings. Avoid deploying a Console organization's ID as a standalone `forceLoginOrgUUID` value in the Claude Desktop policy.